A 400 error when removing the last remaining version of an Agent Skill is expected on the current Claude Skills API: upload a replacement version first, or delete the whole Skill, which takes every version with it. These two rules are reversed for requests sending the `skills-2025-10-02` beta header. There, a Skill can be emptied of versions, but deleting the Skill is refused with a 400 until none remain.